"Thinking is disabled" and "enable thinking" are two phrases with specific meanings in Claude API error messages about turning off thinking. The first isn't limited to the `"disabled"` type, because it also covers `"between_tools"`, the type that Claude Sonnet 5.5 uses. The second refers to adaptive thinking, which a request gets by dropping the `thinking` field or by sending `{"type": "adaptive"}`. The errors themselves are 400 `invalid_request_error` responses.